**`GET /v1/memory_stores/{memory_store_id}/memories` and its two scoping parameters**

`GET /v1/memory_stores/{memory_store_id}/memories` lists the memories in a Claude Managed Agents memory store (beta). `path_prefix` limits the list to one directory. It must end with `/` and matches whole path segments, so `/notes/` returns `/notes/todo.md` and leaves out `/notes-archive/todo.md`. `depth` sets how far below that directory the list reaches. Omitting it or passing `0` covers the whole subtree, and `1` covers only the immediate children. Any other `depth` value returns a `400` error.